**Which Rust SDK call posts to an organization resource's own path**

A request such as `POST /v1/organizations/federation_rules/{federation_rule_id}`, a `POST` aimed at a path ending in a resource ID, is how the Anthropic Rust SDK modifies an existing federation rule. Organization API keys, external keys and federation issuers follow the same pattern on their own paths, with `POST` in place of PUT or PATCH. The method behind each request is named `update`, and it sits on the matching beta accessor below `client.beta().organization()`: `api_keys()`, `external_keys()`, `federation().issuers()` or `federation().rules()`.

```text
client.beta().organization().federation().rules().update(RuleUpdateParams)
    -> BetaFederationRule
```